**Candid plugin for Claude: six tools, correct? What are they called?**

Correct, there are six. The Candid plugin, which the Claude marketplace lists for researching nonprofits and funders using Candid's data, shows these names under its Tools heading, in this order:

- `knowledge_resources`
- `identify_mentioned_organizations`
- `search_organizations`
- `taxonomy_terms`
- `identify_locations`
- `current_date`

Two of the names refer to organizations (`identify_mentioned_organizations` and `search_organizations`), and two begin with `identify_` (`identify_mentioned_organizations` and `identify_locations`). Every name is written in lowercase, with underscores between the words. The plugin's marketplace page is claude.com/marketplace/plugins/candid.